Critical information can be lost when a script prints too much, because many agent harnesses (the software that runs the agent's tool calls) automatically cut tool output past a threshold, e.g., 10-30K characters. An Agent Skill script with potentially large results should therefore return a summary or a reasonably limited amount by default. To let the agent ask for more when it needs to, the script should support flags like `--offset`.